A law student reading a forecast needs to know how far the evidence behind it reaches. For that reason the forecast first states how many past exams were analyzed, gives a sample-confidence rating, and lists caveats. One example caveat concerns a past open-book final when the upcoming exam is closed-book, in which case pattern transfer is only partial. The forecast itself comes from joining the analysis of past-exam patterns with the current syllabus. This is the template of the `exam-forecast` skill in the law-student plugin, published in Anthropic's claude-for-legal GitHub repository.